After moving a language-tutoring product's deploy job to a federation profile, a developer notices that Terraform still seems to act under the old credential. The logs show nothing unusual, and `ANTHROPIC_PROFILE` is set correctly.

The likely cause is a leftover environment variable. In the Anthropic Terraform provider on the Claude API, a set `ANTHROPIC_API_KEY` or `ANTHROPIC_AUTH_TOKEN` wins over a profile, unless the provider block sets `profile`. The provider prints no warning when this happens, which explains the quiet logs.

He should remove whichever variable the job exports. The same precedence applies at a terminal, where an exported key beats a profile from `ant auth login`. In a shell, this clears both variables before Terraform runs:

```bash
unset ANTHROPIC_API_KEY ANTHROPIC_AUTH_TOKEN
```

Once both are gone, neither can override the Workload Identity Federation profile or the login profile that he meant to use.